`{"type": "ephemeral"}`, set as the `cache_control` of a tool result, enables prompt caching for that result in the Claude API. It is particularly useful for tools run by the beta SDK tool runner that return large amounts of data, with document search results as the typical case, because the cached result can serve subsequent API calls. This Python line marks one `tool_result` block, held in `block`:

```python
block["cache_control"] = {"type": "ephemeral"}
```